An upgrade review for code running on `claude-fable-5` or `claude-mythos-5` should look in three places: anywhere a tool call is forced through `tool_choice`, anywhere thinking blocks are passed between models, and anywhere past turns get rewritten. On the next release the first gets a 400, the second runs into model-bound thinking blocks, and the third invalidates them under "preserved thinking". Those are the breaking changes in Claude Fable 5.1 (`claude-fable-5-1`).